**Would a 21st MCP server fit on my agent? Also, one endpoint URL is about 1,500 characters.**

The URL fits, but the extra server doesn't. A single agent in Claude Managed Agents (beta) can declare up to 20 Model Context Protocol (MCP) servers in its `mcp_servers` array, so 20 is the most that one definition holds. Each server's `url`, the endpoint of the remote MCP server, can run to 2,048 characters, which leaves room for your 1,500-character address. If you are already at 20 and need another connection on that agent, one of the existing servers has to go, along with its `mcp_toolset` entry in `tools`.